**Reading, changing or removing one RBAC group**

Once the ID of a role-based access control (RBAC) group is known, that group is addressed at /v1/organizations/rbac_groups/{rbac_group_id}. Reading it is a GET and changing it is a POST, and both give back a `BetaRBACGroup`. Removing it is a DELETE, whose result has a different type, `BetaDeletedRBACGroup`. The Anthropic Python SDK names these beta calls `retrieve(rbac_group_id)`, `update(rbac_group_id, **params)` and `delete(rbac_group_id)`, all on `client.beta.organization.rbac_groups`.

```python
# client: an SDK client; params: request parameters
groups = client.beta.organization.rbac_groups
current = groups.retrieve(rbac_group_id)          # BetaRBACGroup
changed = groups.update(rbac_group_id, **params)  # BetaRBACGroup
removed = groups.delete(rbac_group_id)            # BetaDeletedRBACGroup
```